A team building an invoice-reading tool uses two Terraform configurations: one creates a Claude workspace, and the other manages Managed Agents resources inside it. They worry that someone signed in to the wrong workspace will deploy agents there, so they added a "check your login" note to the README.

The Anthropic Terraform provider can enforce this on the Claude API. In the second configuration, they set `workspace_id` in the provider block:

```hcl
provider "anthropic" {
  organization_id = var.organization_id
  workspace_id    = "wrkspc_01AbCdEf23GhIj"
}
```

Normally the credential determines the workspace, and `workspace_id` works as a guard: the provider stops if the credential acts in a different workspace.

One kind of credential reverses the roles. With a personal key or a service account key scoped to the organization, the `workspace_id` value is what determines the workspace, instead of the credential.